**`agent` on a deployment run**

The `agent` field of a Managed Agents deployment run (beta, Claude API) is a snapshot of the agent at fire time, the moment the run was triggered. Its type is `BetaManagedAgentsAgentReference`, with `type: "agent"`, a string `id` and a numeric `version`. The reference is always fully resolved, because deployments pin both the agent and its version.

```json
"agent": {
  "id": "agent_011CZkYqphY8vELVzwCUpqiQ",
  "type": "agent",
  "version": 1
}
```